**Q: If Anthropic is encrypting our Claude data with our key, haven't we effectively handed control of that key over to them?**

You haven't. Under customer-managed encryption keys (CMEK), your organization keeps full control of the key. You provision it in your own AWS KMS, Google Cloud KMS, or Azure Key Vault, and Anthropic uses it to encrypt certain data in Claude, such as your team's chats, projects, and files. Anthropic gets to use the key for that purpose, while control of it remains with you.

You can also see that use for yourself, since each operation Anthropic performs with the key is recorded in your cloud provider's audit logs. This applies to eligible organizations on Enterprise plans and the Claude Platform that choose to enable CMEK.